**What Get Bundle Plugins does and doesn't report**

Get Bundle Plugins is the Claude Tag API read (beta, Claude Enterprise only) for a Bundle's plugins. The whole list arrives unpaginated, and nothing in it shows whether a plugin loads. Besides working plugins, the list can hold:

* Plugins hidden from members after they were added
* Plugins that stopped loading because they were deleted, withheld by content scanning, or hidden with their marketplace
* Entries stored through claude.ai that aren't plugin IDs

The API lets you send all three kinds back unchanged.